**Q: I'm about to run three agents in parallel on the same document. Can I figure out how to merge their answers once I see what they return?**

That order is backwards, according to Anthropic's article "Common workflow patterns for AI agents—and when to use them" (March 5, 2026). It advises designing the aggregation strategy, meaning the rule for combining the agents' results, before you implement parallel agents at all. The article raises three options: take the majority vote, average the confidence scores, or defer to whichever agent is most specialized. Its reason is practical. With no clear plan for synthesizing results, you can end up holding conflicting outputs from several agents and have no way to resolve them.